**Someone renamed our repo last week. The old URL still works in my browser, so should it work in self-hosted Claude Managed Agents?**

No, use the new URL. The server refuses redirects, including the one for a renamed repository.

While you're checking the setup, these limits also apply:

- SSH and Git LFS are unsupported.
- A repository URL consists of one owner and one repository name, which rules out repositories in GitLab subgroups.
- Your Git host has to accept the token as the password in HTTP Basic authentication, with `x-access-token` as the username.